**For a support chat that stays open for months, can summarization happen again after the first time? If so, which summary counts?**

It can. Threshold compaction on the Claude Messages API (beta `compact-2026-01-12`, edit `compact_20260112`) summarizes older context when input tokens reach the trigger, 150,000 by default, and a long-running conversation might go through several compactions. Each one returns a `compaction` block at the start of an assistant response.

The last `compaction` block reflects the final state of the prompt: its summary replaces the content that came before it. A block with `null` content is the exception, because no summary was generated and the API ignores it. Keep passing the response content back on later requests so that the API receives the latest block.